**What goes into the morning brief in Salesforce in Claude, and can I act on it or only read it?**

In Salesforce in Claude, the personalized morning brief lists the day's meetings, deals closing soon, at-risk opportunities, and unread threads that need a reply. After you schedule it, the brief runs in the background, and you can open it anywhere you use Claude, including on the go in the Claude app. You can also act from it: tell Claude to push a close date, change a stage, or add a follow-up task, and Claude makes that update in Salesforce. Fridays work a little differently, since the brief wraps up the week and drafts an update for your manager.